**Anthropic opened a Safety Case for us. How do I see what was actually flagged?**

I can list cases over HTTP, but the case object only seems to hold IDs and a policy category. Where's the content?

**Answer:** The case points to the content without containing it. In the Safety Cases API, which is in beta and belongs to the Compliance API, each Safety Case has a `transcripts` array listing its flagged messages. Every entry carries an `item_id`:

```json
"transcripts": [
  {
    "item_id": "msg_01XFDUDYJgAACzvnptvVoYEL",
    "user_profile_id": null
  }
]
```

Investigating the case means going through that array and retrieving each message separately, sending its `item_id` in a message read. In the Python SDK, that read is `client.beta.compliance.review.items.retrieve(...)`.